# Support playbook: what a customer saw while linking a Claude organization

"It didn't work" can describe several different outcomes of the approval step in Claude Platform OAuth, a Beta Service whose endpoints and behavior can change. Ask first where the customer's browser ended up.

**The browser stayed on an error page at `auth.claude.com`.** One cause is a stale `request_uri`, the single-use handle that the pushed authorization request (PAR) endpoint issues for 10 minutes. When it has expired or has been used once, `auth.claude.com` displays its own error page and sends no redirect, so your callback never runs. Have the customer begin again from your product, so that your back end makes a new pushed authorization request.

**The browser came back to your app.** The failure is in the query string of your redirect URI, in the parameters `error`, `error_description`, `state`, and `iss`. The values are standard OAuth 2.0 errors from RFC 6749, with `user_profile_already_linked` as the one exception.

| `error` | What happened | What to tell the customer |
| --- | --- | --- |
| `access_denied` | The person declined, or can't approve this request. | The request wasn't approved. Don't assume that they refused, because the value covers both cases. |
| `server_error` | `auth.claude.com` failed to process the request. | Please try again. |
| `user_profile_already_linked` | Their organization is linked to your app through a different user profile, or this user profile is linked to your app through a different organization. | An existing link conflicts with this one. |

**The customer approved, but the link still failed.** Look at the token endpoint's response. It also returns `user_profile_already_linked`, when the profile or the organization was linked another way between the approval and the code exchange.